After a reorganization at a manufacturing company, the security lead finds the Phished account full of leftovers: a closed site, a merged team, an admin who has moved on, and old pages and mail settings. He wants to know whether Claude can be used to remove things there as well as add them.

The Phished connector in the Claude Marketplace, which connects Claude to a Phished tenant, lists delete tools alongside its create tools. For structure and people, there are `delete-location`, `delete-department` and `delete-administrator`. For content, the list includes `delete-landing-page`, `delete-email-branding-template` and `delete-button-response`. Configuration can be removed with `delete-smtp-profile` and `delete-allow-block-list-entry`, and an activation report with `delete-activation-report`. The closed site, merged team and departed admin correspond to the first three tools. According to Phished, its MCP server lets users control their tenant directly through all endpoints in the Phished API.